# Threat model: risks and countermeasures for Claude's computer use tool

The computer use tool lets Claude view a desktop through screenshots and act on it with mouse and keyboard, while the developer's application runs each call. Its risks differ from those of standard API features, and they grow when the desktop reaches the internet.

| Threat | Suggested precaution |
|---|---|
| Direct system attacks or accidents | A dedicated virtual machine or container with minimal privileges |
| Information theft | No model access to sensitive data, such as account login information |
| Malicious content | Internet access limited to an allowlist of domains |
| Decisions with meaningful real-world consequences | Confirmation by a human |

**The threat behind several rows.** Prompt injection is content that carries commands aimed at the model. A deployment on `claude-opus-5-6`, or on any other model that supports computer use, has to assume that in some circumstances Claude follows commands found on a webpage or in an image even when they conflict with the developer's instructions, or makes mistakes because of them. The developer's countermeasure is isolation of Claude from sensitive data and actions.

**Controls supplied by Anthropic.** The model is trained to resist such injections. On top of that, classifiers automatically scan what the tool returns, screenshots included. When they flag a possible injection, they steer the model to check whether the instruction really came from the developer before it acts.

**Residual risk.** The classifiers do not replace the table above; those precautions remain important with the classifiers running.

**Changing the default.** The extra layer is not ideal for every use case, for instance one with no human in the loop. A developer who wants it turned off contacts support at https://support.claude.com/en/.